**Three ways a machine appears without an OEE figure on the floor view**

In the claude-for-manufacturing plugin, the `daily-production-report` skill draws a floor view from a saved floor layout. The floor layout contract separates several situations in which a machine shows no OEE (overall equipment effectiveness) value, and each looks different to the reader of the report.

| Situation | What is absent | What the floor view shows |
|---|---|---|
| No figures for the machine | Its row in the figures block | "No data", in grey |
| Figures without OEE | The OEE value only; the row is there | "OEE N/A", in grey, with availability |
| Unconfirmed layout | The `Confirmed by` header value | Outlines only, for all machines |

The first two situations are both grey and both concern one machine. They differ in how much is known. When the figures block has no row for a machine, the contract leaves that machine out of every average, and it forbids showing it as 0%. When the row exists and only OEE is missing, the view still gives the machine's availability and lists the reason that OEE is not there.

The third situation comes from the layout itself and affects the whole site. `Confirmed by` records the name or role typed by the person who confirmed the matches between drawing labels and assets, with the date. Each machine row has a status of `confirmed`, `proposed` or `unmapped`, and figures are drawn only for `confirmed`. If `Confirmed by` is absent, the skill handles all rows as `proposed`, draws nothing but outlines, and tells the reader that the layout needs confirming.